Ngozi runs a one-person bookkeeping practice and subscribes to Claude Max. She is sketching a script that would sort her clients' expense descriptions into categories, and before writing it she wants a number: how much use from her own code does the subscription include each month?

The figure is $100. Under the change Anthropic announced on October 7, 2026, the Claude Max plan includes $100 in API credit a month for the Claude Platform, which is where subscribers run apps and agents that they build themselves. That amount is specific to Max; the Ultra plan gets $200 a month, and Team is calculated per seat. Ngozi claims her $100 by going to Settings > Billing and linking a Claude Console organization, and she can run the script without adding a payment method.